**Q: We just set up a new workspace for our team on the Claude platform, and I'd love to script the onboarding. Which API calls show who is in the workspace and add someone new?**

Both operations use the same path in the Claude Workspaces API, and the HTTP method decides which one runs:

```
GET  /v1/organizations/workspaces/{workspace_id}/members
POST /v1/organizations/workspaces/{workspace_id}/members
```

The `GET` request is List Workspace Members, which shows the workspace's members. The `POST` request is Create Workspace Member, which adds one. In both cases, `{workspace_id}` is the ID of your team's workspace. Working with one existing member uses a longer path that ends in `/members/{user_id}`.